Hana, a product engineer, uses Claude on claude.ai with outside tools connected to it. When she moves over to Claude Code to write the implementation, she copies results from the browser and pastes them into her prompt, because she assumes those connections only work on the website.

Claude Code 2.1.46 (February 18, 2026) added support for using claude.ai MCP connectors in Claude Code. MCP is the open standard behind those connections, and from that release the connectors from claude.ai could be used in a Claude Code session. Hana runs `claude --version` to confirm that she has 2.1.46 or later. For people who want the opposite, version 2.1.63 (February 28, 2026) added the environment variable setting `ENABLE_CLAUDEAI_MCP_SERVERS=false`, which opts out from making claude.ai MCP servers available.